# Onboarding checklist: preparing a PHP project for the Claude API

Work through these items in order when adding the Anthropic PHP SDK to an existing application.

**1. Confirm the runtime.** The SDK runs on PHP 8.1.0 or higher.

**2. Add the packages.** One Composer command brings in the SDK and an HTTP client:

```bash
composer require "anthropic-ai/sdk" "guzzlehttp/guzzle:^7"
```

**3. Know which HTTP client is in use.** The SDK sends HTTP through PSR-18, the PHP standard interface for HTTP clients, and it finds any installed PSR-18 client by itself. Guzzle is the recommended choice, since the SDK prepares it for streaming without extra setup.

**4. Check the scope of the API key.** A personal or service account key that is scoped to the organization needs a workspace ID alongside it. Send that ID in the `anthropic-workspace-id` request header. API keys are not the only way to authenticate: Workload Identity Federation is one of the other options.

**5. Run a smoke test.** Create a client, send one message and print the reply:

```php
use Anthropic\Messages\Model;

$client = new Client();

$message = $client->messages->create(
    maxTokens: 1024,
    messages: [['role' => 'user', 'content' => 'Hello, Claude']],
    model: Model::CLAUDE_OPUS_5_6,
);

$textBlock = array_find($message->content, static fn ($block): bool => $block instanceof \Anthropic\Messages\TextBlock);
echo $textBlock?->text;
```

The reply's `content` holds blocks rather than a single string. The test picks out the `TextBlock` and reads its `text` property, and the `?->` operator covers the case where no text block is found.